Custom retry logic for the Claude API need not guess a delay after being rate limited. A 429 response can state the wait itself, in seconds, through the `retry-after` header. One type of 429 omits it. When the cause is the monthly spend cap of the organization's usage tier, there is no `retry-after` value to honor, and repeated attempts are rejected until access resumes.